A restarted message thread, created from the summary that Claude's beta threshold compaction (`compact-2026-01-12`) wrote at the token trigger, is continued from its own first response `id`. The client's copy of the conversation changes too: it now starts at the `assistant` message containing the `compaction` block. After a 404 error, replay from that message. Threads accept threshold compaction on the Claude API, Claude Platform on AWS, and Claude in Microsoft Foundry.